**Decision guide: who decides what in an nda-review triage**

The nda-review skill in the commercial-legal plugin of Anthropic's claude-for-legal repository sorts non-disclosure agreements (NDAs) into GREEN, YELLOW and RED. It assigns each kind of question to a specific owner.

**Is a given term acceptable?** The playbook decides. The skill takes no position on any NDA term, because positions are recorded in `~/.claude/plugins/config/claude-for-legal/commercial-legal/CLAUDE.md`. For attorneys' fees, Claude is told to find any fee-shifting provision, note whether it is mutual, one-sided or prevailing-party, and apply that file. For governing law, the reference is `Governing law and venue` under `## Playbook`.

**What happens to a YELLOW item?** A human decides. YELLOW marks an NDA that needs a lawyer's eyes on one or two specific things, and the skill surfaces those items without making the call.

**Should the company accept a large counterparty's form?** That decision is escalated. The skill observes that Fortune 500 counterparties generally won't negotiate NDAs. It tells Claude to calibrate a RED flag, the bucket that stops an NDA, by asking whether the issue is truly a deal-breaker or only "different from our form". If the business relationship matters, the real question is whether to accept the counterparty's paper, and the instruction is "escalate that decision, don't make it."

**What is the next step?** The lawyer picks. Claude is told to close with the next-steps decision tree from `## Outputs` in the plugin's CLAUDE.md, with options tailored to the triage result. The tree starts from five default branches, which the skill treats as a starting point and not a lock-in:

1. Draft the X
2. Escalate
3. Get more facts
4. Watch and wait
5. Something else